Backend automations that connect to Slack, Gmail, Notion, and hundreds of other services are among the things a user can build with CodeWords, a plugin in the Claude marketplace, going by that plugin's listing. For someone who needs a web app rather than an automation, the listing says CodeWords also builds full-stack web apps, which are deployed to the user's own URL.